# Decision guide: how far to rely on an MCP extension

Model Context Protocol (MCP) extensions carry a maturity stage under SEP-3392 (Extension Lifecycle), a Final process proposal created 2026-09-25. The stage tells an implementer when an extension's behavior may change and who reviews the change. The classifications below are the ones assigned when the SEP reached Final.

**You need predictable change points.** Choose a Stable extension. `ext-apps` and `ext-auth` were classified as Stable, with specifications under `specification/stable/`, and from Final onward their published specifications change only when a core protocol revision arrives. That rule covers every Stable extension. To prepare for what is coming, read the extension's `draft/` directory, where pending changes are visible ahead of the revision.

**You need Skills, Tasks or the server card extension.** `ext-skills`, `ext-tasks` and `ext-server-card` were classified as Beta. The classification itself left their identifiers and wire behavior alone. It moved their specifications to `specification/beta/`, so default-branch links to the former paths stopped working.

**You are weighing any Experimental or Beta extension.** Two hazards apply:

- Iteration happens without Core Maintainer review. An insecure design can reach an implementation before anyone with security expertise has examined it.
- Breaking changes are allowed under an unchanged identifier. Two peers built for different revisions can agree to use the extension and still misparse what the other sends. Implementations MUST validate extension data, as SEP-2133 requires.

| Stage | When behavior can change | Who approves iteration |
| - | - | - |
| Experimental, Beta | As the extension iterates, including breaking changes | Extension Maintainers |
| Stable | With a new core protocol revision | Follows the Stable revision rules |